# The drain: how a Claude Code self-hosted runner shuts down

A runner is the process that serves Claude Code cloud sessions in a self-hosted environment, a feature in public beta on Team and Enterprise plans. When it receives `SIGTERM`, it stops accepting new sessions and begins a graceful shutdown called a drain. The exception is a runner started with `--defer-shutdown-max-min` (Claude Code v2.1.238 or later), which delays the drain.

The drain proceeds in three steps:

1. The runner waits up to `--drain-wait-sec` seconds for turns that are still running.
2. It terminates each session's process tree, including any command Claude was still running. A process that is still running after its shell command exited is not terminated.
3. It runs the `post-session` lifecycle hook.

Each step has a time allowance, and the runner adds them up with some headroom:

| Component | Default |
| :- | :- |
| `--drain-wait-sec` (step 1) | 0 seconds |
| `--session-stop-grace-sec` (step 2) | 5 seconds |
| `--post-session-hook-timeout-sec` (step 3) | 60 seconds |
| Fixed headroom | 15 seconds |
| Total | 80 seconds |

Setting `--push-outcome-on-release` adds 30 seconds more.

The runner logs the total at startup, in a line such as `This runner needs up to 80s`. That number is the lower bound for the stop timeout, meaning how long the process supervisor waits after `SIGTERM` before it kills the runner.

All of these timings describe runners only. The `claude self-hosted-runner orchestrator` process has timings of its own, which are sized through `--shutdown-drain-sec` and the orchestrator's own stop timeout.